**Retiring the "last message number" file in a bookshop bot**

To avoid repeating itself after restarts, an independent bookshop's Go bot saves a counter of agent messages to disk. The counter drifts whenever the process dies before writing it.

Claude Managed Agents can list a session's past events, and each has an ID, so a reconnecting client can rebuild its deduplication set from the session itself. With the event stream already opened through `StreamEvents` and buffering, walk the history in the Go SDK:

```go
seenEventIDs := map[string]struct{}{}
history := client.Beta.Sessions.Events.ListAutoPaging(ctx, session.ID, anthropic.BetaSessionEventListParams{})
for history.Next() {
    seenEventIDs[history.Current().ID] = struct{}{}
}
if err := history.Err(); err != nil {
    panic(err)
}
```

The `map[string]struct{}` holds every `history.Current().ID`. Check `history.Err()` before tailing begins, then skip any live event whose ID is in the map. A call paused for approval in that history, with no confirmation and no result, still needs an answer.